**Troubleshooting entry: reading MCP tunnel messages by the tool that printed them**

Operators of a Claude Enterprise MCP tunnel see messages from several tools. This entry covers three of them. For research preview tunnels, it holds only on release 3.0.0 or later.

**From the tunnel client: `relay authenticated`, over and over.** A client refused because the tunnel is at capacity waits and repeats this line. The confirmation is `relay reports this tunnel at capacity`, which is logged only in about the first minute of the wait. Read the log without `--since` to find it. On Helm, ignore an older occurrence from a pod that shows `2/2` under `READY`.

**From certificate renewal by the setup component (Helm or Docker Compose):**

- `certificate renewal completed successfully`: the renewal worked.
- `not yet due for renewal; skipping`: more than 30 days are left.
- `setup did not finish the change to a new CA` or `run init first`: setup has to run. If the setup component created the certificate authority (CA), run setup with a new token. If you created it, run setup again, which needs no token. Rerun the renewal afterward, and expect a skip if setup issued a new certificate.

On the first Docker Compose host, the renewal command is:

```bash
docker compose run --rm -T setup renew-cert --output=dir:/data --renew-before=720h
```

**From cosign, while verifying a release: `no signatures found`.** Don't install or run the chart or image. Confirm three things and verify again: cosign is version 3 or later, the address is the public `us-docker.pkg.dev` one, and the digest matches the MCP tunnel releases list. If the error remains, or cosign prints anything other than this or `tuf refresh failed`, contact your Anthropic account team.